Nadia is building an admin script that changes one thing about how a Workspace's retained data is handled. Her serializer fills every unused field with null, and she assumed that was the way to say "leave this alone".

For the `inference_data_privacy` parameter of the Claude API's Update Workspace endpoint (beta organization API), it is not. The parameter changes where the Workspace's retained inference data and transcript copies go, and whether Anthropic's human review applies. It has three members: `human_review`, `safeguards_storage` and `transcripts_storage`. Neither the parameter nor those members can be null, and an omitted member is left unchanged. The request also needs the `anthropic-beta` value `efs-2026-10-01`, and an OAuth token or an API key belonging to a user or service account.

Nadia drops the unused members:

```
POST /v1/organizations/workspaces/{workspace_id}
anthropic-beta: efs-2026-10-01

{"inference_data_privacy": {"human_review": {"type": "enabled"}}}
```